Four levels, given in the order enterprise → project → user → local, make up a hierarchy for arranging CLAUDE.md memory files. Organizing files across these levels is one of the aims stated in the marketplace listing of a plugin that also sets out to keep the files scannable and token-lean. That plugin, found in the Claude marketplace, is Claude Md Composer.